`judge_model` and `judge_usage` are optional `results.jsonl` fields that bring grader spend into the cost of a `/claude-api build-eval` eval of a Claude app. The figure `cost_usd` is derived from a row's `model` × `usage`, and `judge_model` × `judge_usage` is added when those fields exist. Leave them off a model-graded eval and as much as half of the true cost goes unseen. The runner itself performs no cost calculation, which means swapping models cannot drag along an outdated rate.